Security teams asked Anthropic for the same visibility into one place that they have everywhere else on the endpoint: the isolated virtual machine where Cowork and unified Claude run shell commands and code when working locally on a user's computer. Admins can get it by running their organization's sensor inside that machine, with activity flowing to the console the team already watches. Cloud Cowork sessions are outside its coverage. Anthropic calls this the Endpoint Detection and Response (EDR) integration.